A consumer user of Claude Code can open claude.ai/settings/privacy at any time to change data training preferences. That control is one of Anthropic's privacy safeguards, alongside limits on how long sensitive information is retained and restrictions on access to session data. Which terms govern a user depends on the plan: Free, Pro, Max and Ultra fall under the Consumer Terms, while Team, Enterprise and API use falls under the Commercial Terms of Service.